**I'm on the Free plan, so I assume skills in Claude are off limits to me. Right?**

No, Free is included. Skills in the Claude apps (directories of instructions, scripts, and resources that Claude loads for specific tasks) are available on the Free, Pro, Max, Ultra, Team, and Enterprise plans. The requirement that catches people is a setting rather than the plan. Skills run in Claude's code sandbox, so **Code execution and file creation** has to be on. Being on an eligible plan isn't enough if that capability is switched off.